Zoom Video SDK BYOS (Bring Your Own Storage) saves cloud recordings directly to the customer's Amazon S3 bucket under a path structure that includes the bucket name, the year, month and day, and a GUID. The `build-zoom-video-sdk-app` skill in the partner-built Zoom plugin for Claude gives it as follows.

```
Buckets/{bucketName}/cmr/byos/{YYYY}/{MM}/{DD}/{GUID}/cmr_byos/
```

The skill gives the setup location for BYOS as Developer Portal → Account Settings → General → Communications Content Storage Location.